Billed and unbilled work are treated differently in Claude API latency optimization. Timing a change is billed, since it means sending real API calls. Reading the code that calls the API and going through timing logs that already exist is unbilled. When no budget has been given, the unbilled analysis can still be completed in full, and the paid measurement is left as a single step that waits for approval.